# Side by side: `multiagent_20261001` and `coordinator` blocks in an advisor change

Two agents in Claude Managed Agents (beta) can need the same change, a different advisor model, and still require different request contents. The deciding factor is the type of the `multiagent` block (`Multiagent` in C# and Go) on the agent as you retrieved it.

## Why the advisor changes at all

An advisor is a second model that the agent consults. The API checks the combination of agent model and advisor model as it stands once an update is applied, and it answers with a 400 error unless the two form a valid pair. When the model you are moving to doesn't pair with the advisor you have, the advisor's model has to change within that same update.

## What to send

| | `multiagent_20261001` | `coordinator` |
| --- | --- | --- |
| Contents of the block you send | Just `type` and `advisor` | The complete block as retrieved, carrying the advisor's new model |
| Settings that you omit | Kept by the agent | Set to their defaults |

The risky mistake is to treat a `coordinator` block like the other type. A short block with only the advisor in it sends every other setting back to its default. With `multiagent_20261001`, the short form is the correct one, and the remaining settings of the block survive.

## Assembling the update

Retrieve the agent and read the block's type before building anything. A single update then carries three things:

1. `model`, as an object with the new model's ID and each setting that you chose, such as `effort`, `speed` or `inference_geo`.
2. The `multiagent` block, in the form that its type calls for.
3. Any prompt changes that you drafted for the new model.

On Amazon Bedrock, parts of this procedure don't apply as written.